**My handler for Claude's `str_replace_based_edit_tool` covers reading files and replacing text. Am I done?**

You are halfway there. The text editor tool, which is Anthropic's client-side tool for working with files through the Messages API, has four commands, and your application has to handle every one of them:

- `view` examines a file's contents or lists a directory's contents.
- `str_replace` swaps a specific string in a file for a new string.
- `create` makes a file.
- `insert` adds text at a specific line number.

You have `view` and `str_replace`, so `create` and `insert` remain. The command name arrives in the `command` field of the `input` object inside Claude's `tool_use` block, and your handler can branch on that field. Check also that your `view` branch accepts directory paths as well as file paths.